**Q: I'm setting up a Managed Agents agent in the Claude Console rather than through code. I found the domain allow and block controls, but where are the search location and the fetch size cap?**

Those two live in the agent's **Raw** view. The Console's agent form has allow-list and block-list controls for the web tools, `web_search` and `web_fetch`, which correspond to the `allowed_domains` and `blocked_domains` settings. For the other two, open the Raw view and set them on the tool's `configs` entry in `agent_toolset_20260401`. `user_location` goes on `web_search` and gives an approximate location. `max_content_tokens` goes on `web_fetch` and caps the fetched text entering context at a positive integer such as `50000`.